Workflows and models both evolve over time, so a Skill that passed its tests at launch can later drift or regress. Running the evaluations again at intervals is how an organization catches this. Combined with watching how the Skill is used and gathering comments from its users, that practice makes up the monitor step for Agent Skills deployed to Claude in an enterprise.